A developer building a code review bot wants to show a status line such as "Checking whether session.py refreshes tokens" while the agent works. She has been collecting notes from `text` blocks, and after a model switch some notes are missing there.

Claude Platform calls these notes progress updates: short notes that Claude writes before tool calls. On the supported models they arrive as `thinking` blocks. Those models are `claude-fable-5-2`, `claude-mythos-5-2`, `claude-fable-5-1`, `claude-mythos-5-1`, `claude-fable-5`, `claude-opus-5-6`, `claude-opus-5-5`, `claude-sonnet-5-6` and `claude-sonnet-5-5`. Any other model writes such notes as `text` blocks.

On a supported model, her bot should read `thinking` blocks as well. To get update text while reasoning stays empty, she sets thinking `display` to `"updates"` and sends the `thinking-display-updates-2026-08-18` beta, since the feature is in beta.